The escalation process in SEP-2148 (MCP Contributor Ladder, created 2026-01-15) has three steps for Model Context Protocol disputes. The person escalating first documents the decision, the options that were considered, and the points of disagreement. They then present this to the escalation authority, the role named for that issue type in the escalation matrix, with a clear ask. The authority responds in one of three ways: it provides binding guidance, requests more information, or escalates further if needed.